# Questions and answers: issuers and tokens in MCP 2026-07-28

These answers describe authorization rules in the 2026-07-28 revision of the Model Context Protocol (MCP) specification. An issuer identifier is the value that identifies an authorization server.

**Can a client reuse its credentials with a second authorization server?**
It cannot. SEP-2352 clarified that client credentials are bound to the authorization server that issued them, and clients MUST NOT present them to a different one.

**How should saved credentials be stored?**
Persisted credentials MUST be keyed by the issuer identifier. If the authorization server changes, the client MUST register again.

**Is the `iss` parameter mandatory in authorization responses?**
For authorization servers it is a SHOULD, following RFC 9207. The client's duties are stricter. An `iss` that is present MUST be validated against the recorded issuer before the authorization code is redeemed.

**What if the response has no `iss`?**
That depends on what the authorization server advertises. If it advertises support for `iss`, the client MUST reject a response that lacks the parameter (SEP-2468).

**Does the issuer check also apply to metadata?**
It does. A client MUST NOT use authorization server metadata in which `issuer` is different from the issuer identifier that the client looked up.

**How does a client show that it wants refresh tokens?**
It SHOULD list `refresh_token` among its `grant_types` metadata, according to the guidance added by SEP-2207.

**Should an MCP server advertise `offline_access`?**
It SHOULD NOT. The scope is to be kept out of both the `WWW-Authenticate` scope and the server's Protected Resource Metadata.